**Use incognito**

**Use incognito** is the ghost icon at the top right of the home screen in Claude Desktop on third-party platforms (3P). With it a user starts an incognito chat, one that stays out of history and search and in which Claude doesn't use memory. Starting such chats depends on the administrator having set `incognitoChatsEnabled` to `true`. That key is off by default and requires Claude Desktop 20.10192.0 or later.